**Q: I was planning to read the host's theme with `getHostContext()` right after constructing my ext-apps `App`, before connecting. That's fine, isn't it?**

No, call `app.getHostContext()` after `connect()`. In an MCP app widget built with `@modelcontextprotocol/ext-apps`, `getHostContext()` reads the host context, which holds details such as the theme and display mode. For live updates, such as the user toggling dark mode or expanding to fullscreen, subscribe with `app.onhostcontextchanged = (ctx) => {...}`. The `build-mcp-app` skill in Anthropic's `mcp-server-dev` plugin orders the calls this way:

```js
const applyTheme = (t) =>
  document.documentElement.classList.toggle("dark", t === "dark");

app.onhostcontextchanged = (ctx) => applyTheme(ctx.theme);
await app.connect();
applyTheme(app.getHostContext()?.theme);
```